**Can a Claude Teams admin get the zero data retention option for Claude Code that I heard about?**

That offering belongs to Claude Enterprise only. The Claude Teams and Claude Enterprise product interfaces are not eligible for zero data retention (ZDR), with a single exception: Claude Code on Claude Enterprise.

Even there it is neither universal nor automatic. Only qualified Claude Enterprise accounts can get it, and Anthropic has to enable it separately. It is also distinct from Legacy ZDR, the arrangement that covers eligible Claude API features and Claude Code used with API keys from a Commercial organization. Details are at https://code.claude.com/docs/en/zero-data-retention, which applies to Claude Enterprise organizations only.